Three local hosts can receive the callback when a desktop or CLI app signs people in with Claude, a Beta Service: `[::1]`, `127.0.0.1`, and `localhost`. Both client types have this option. If the app needs the freedom to use any port, it registers a redirect URI such as `http://localhost:*/callback`, where the asterisk stands for the port. The authorization request then states the actual port in the `redirect_uri` parameter.